Gabriel administers accounts at a marketing agency and dislikes passing one secret around to every copywriter who uses the Claude desktop app. None of them has AWS tools installed.

AWS sign-in solves this for Claude Desktop on 3P (Claude Desktop configured with a third-party inference provider) on Claude Platform on AWS. Each person logs in through the agency's IAM Identity Center, and that person's own AWS credentials sign every request. No key is shared.

Gabriel's part happens in the IAM Identity Center console. He creates a permission set with an inline policy that allows `aws-external-anthropic:CreateInference` and `aws-external-anthropic:CountTokens` on his workspace ARN, along with `sts:TagGetWebIdentityToken` and a condition-restricted `sts:GetWebIdentityToken`. He then assigns that permission set, together with the copywriters who need access, to the AWS account that contains the workspace.